**What should an application owner actually tell the threat-modeling agent? A sample would help.**

The Claude Cookbook vulnerability detection agent (April 22, 2026, Python Claude Agent SDK, `claude-opus-4-7`) includes sample owner answers on three topics. They describe `canary`, its small C test program with planted bugs:

```python
OWNER_ANSWERS = """\
- Deployment: `canary` is a local CLI that reads a file path from argv; it is
not network-facing.
- Attacker control: the input file is fully attacker-controlled (think email
attachment or downloaded file opened by the user).
- Blast radius: the process runs as the invoking user with no sandboxing;
memory corruption is code execution as that user.
"""
```

Deployment says how the program runs, attacker control says which input is hostile, and blast radius says what a compromise reaches. The agent uses these answers to update likelihood and impact. Any real target requires authorization to assess its code.